# Questions and answers: missing configuration in Claude Code on Claude Models on Google Cloud (Anthropic managed)

These answers apply when Claude Code uses the Claude API that Anthropic runs through your Google Cloud project.

**The error says `No workspace ID found` and mentions `workspaceId`. Where do I pass that option?**

You don't pass it anywhere in Claude Code. The `workspaceId` constructor option exists for developers who call Anthropic's SDK from their own code. In Claude Code, put your workspace ID in `ANTHROPIC_GOOGLE_CLOUD_WORKSPACE_ID` and restart.

**What does `No project was given` need?**

It needs your Google Cloud project ID in `ANTHROPIC_GOOGLE_CLOUD_PROJECT`, followed by a restart of Claude Code. Both variables can live in the `env` block of `~/.claude/settings.json`, with your own values in place of the examples:

```json
{
  "env": {
    "CLAUDE_CODE_USE_ANTHROPIC_GOOGLE_CLOUD": "1",
    "ANTHROPIC_GOOGLE_CLOUD_PROJECT": "my-project-id",
    "ANTHROPIC_GOOGLE_CLOUD_WORKSPACE_ID": "wrkspc_01ABCDEFGHIJKLMN"
  }
}
```

**How do I fix `Could not load Google Cloud credentials`?**

Create your Application Default Credentials again. With a Google account, run `gcloud auth application-default login`, and unset `GOOGLE_APPLICATION_CREDENTIALS` if it is set, because the file it names takes the place of the credentials that the command saves. With a service account key file, point `GOOGLE_APPLICATION_CREDENTIALS` at a new key.

**I edited a variable. What comes next?**

Restart Claude Code, then run `/status` to see whether the new value shows. When it doesn't, read "A value you set is ignored" in the Claude Code documentation.